Exported maintenance history can be mistaken for this morning's tickets if it sits unlabelled among other sources. That is why Claude is told to state in the report's freshness banner that maintenance data is only as fresh as the export whenever no CMMS (maintenance system) connector, such as Limble, is live. Otherwise the loss is minor: having no such connector is the default, the CMMS supplies one of about ten inputs, and the scheduled export already carries assets and maintenance work orders. The guidance belongs to `data-consolidate` in the Claude for Manufacturing plugin.